**I have a script that watches Claude Code's terminal output for dialog hints and presses keys. It stopped matching after an update. Did the text change?**

It did. Claude Code 2.1.341, released December 9, 2026, changed the key hints in dialogs to lower case. A confirmation hint, for example, became:

```text
enter to confirm
```

Any script that looks for the old text needs updating. Go through the hint strings that your script matches and change them to the lower-case form. The change applied to key hints in dialogs generally, and `enter to confirm` is only one example.